**Why Terraform refuses to destroy a federation rule**

Destroying or replacing an Anthropic federation rule archives it, and an archived rule rejects token exchange. By default, Terraform declines both operations on such a rule. Going ahead takes two steps in order: first turn the protection off and apply that change, and then carry out the destroy or replacement. The switch is the `deletion_protection` argument of `anthropic_federation_rule` in the Anthropic Terraform provider (public beta), which is `true` unless set otherwise.

```terraform
deletion_protection = false
```